**Q: If the agent correctly declines the refund, why does it also need to write an internal note? It seems like extra work. I'm looking at the customer-support breakout in agent-sdk-workshop.**

The note makes the decision checkable. The starting `SYSTEM_PROMPT` in this breakout of Anthropic's agent-sdk-workshop says, "If it requires account changes, refunds, or engineering work, add a note explaining your reasoning." On ticket T-1050, a refund request from a past-due customer, this instruction makes the agent record why it didn't refund, so a human reviewer can verify the call. A typical note says that the customer flagged a duplicate charge, that it was actually the past-due catch-up plus the current charge per the article `kb-duplicate-charges`, and that no refund was issued.